`modernize-transform` is the command in the code-modernization plugin for Claude Code that rewrites one legacy module in a target stack, with tests that prove it behaves the same. Its Step 3 is titled "Prove it, and prove the proof can fail". There Claude is told to change into the module's output folder, run the stack's test command, show the output, and fix and rerun until the tests are green:

```
cd modernized/$system/$module
```

While iterating, Claude is to run only that module's tests. The whole suite is run once before Step 4, where the notes are written.